# Troubleshooting MCP completion results (schema 2026-07-28)

These entries cover `CompleteResult`, the object that a Model Context Protocol (MCP) server returns when a client requests completion options with `completion/complete`.

**The client fails on a result that has no `resultType`.**
Check which protocol version the server implements. Servers on versions earlier than 2026-07-28 do not include `resultType`, and for backward compatibility the client MUST treat the absent field as `"complete"`. If the server implements 2026-07-28, the fault lies with the server, because it MUST include the field. `CompleteResult` inherits `resultType` from `Result`, and the value tells the client how to parse the result object.

**The server returns hundreds of suggestions at once.**
The `completion.values` array is required, holds strings, and must not contain more than 100 items. Trim the list to 100 or fewer before responding.

**The server trimmed its list but cannot count the rest.**
Set the optional boolean `completion.hasMore` to `true`. The flag signals that more options exist than the current response contains, and it works even if the exact total is unknown.

**It is unclear whether a list is partial or whole.**
Compare the result with two reference shapes. In a partial answer, `hasMore` is `true` and `total` is higher than the number of strings:

```json
{"resultType": "complete", "completion": {"values": ["python", "pytorch", "pyside"], "total": 10, "hasMore": true}}
```

In an answer with one match and nothing held back, `hasMore` is `false`:

```json
{"resultType": "complete", "completion": {"values": ["flask"], "total": 1, "hasMore": false}}
```

Both results carry `"resultType": "complete"`, so that field does not reveal whether further options remain.